**Claude Security: the October 21, 2026 release**

Claude Security is Anthropic's product for finding vulnerabilities in code. On October 21, 2026, Anthropic announced a new version with four main changes. It monitors repositories continuously as the code changes, it tracks each finding (a reported vulnerability) until it is fixed, it learns from context that a team adds, and it connects to other tools through an API and MCP. The new version became available that same day in public beta for Claude Enterprise customers.